**Who resends the request when a new project isn't found yet?**

The caller does. Right after creation, a project can be reported as missing for a short time by the Claude Admin API's beta project tags endpoints, and the SDK passes that failure along without trying again. Add the repeat attempt yourself, and limit it to projects that were just made. The status to watch for is `404`, and for every project that isn't brand new, a `404` should not be repeated.